**Q: I'm new to this. What should I have ready before hooking Claude Desktop up to Claude Platform on AWS?**

Three things need to be in place for Claude Desktop on 3P:

1. **A recent app.** Every device needs Claude Desktop 19.9903.0 or later.
2. **A Claude Platform on AWS workspace.** Write down its ID and its region. You find both in the AWS Console under **Claude Platform on AWS > Workspaces**.
3. **Outbound web identity federation.** This has to be turned on for your AWS account, and it is a one-time step for the account.

With those done, you can pick an authentication method (AWS sign-in, an AWS profile, an API key, or a helper script) and enter the connection.